**Q: If I build a good prospect list with Lusha inside Claude, I believe I can save it somewhere my teammates can open later. Have I got that right?**

You have. The Lusha plugin for Claude includes a capability called workspace tables, which saves results to a Lusha table that your team can reopen. Suppose you ask Claude for a set of contacts filtered by title and location: the results can go into a Lusha workspace table, and colleagues can return to that table afterward. Workspace tables are listed separately from CRM enrichment, which pushes records to Salesforce, HubSpot, Zoho, Pipedrive or SalesLoft.